Three Zoom Phone endpoints act on a user's shared access setting: one adds it, one updates it and one deletes it. Each accepts a granular OAuth scope listed in three forms, namely unsuffixed, with `:admin` and with `:master`. The unsuffixed forms, in the order add, update, delete, are:

```
phone:write:shared_setting
phone:update:shared_setting
phone:delete:shared_setting
```

The partner-built Zoom plugin in Anthropic's knowledge-work-plugins repository records these `shared_setting` scopes in the Users table of its granular scopes reference.